A `CalculateSum` input class with the annotated fields `public double a` and `public double b` is all that the Claude API's Java SDK needs to generate a JSON schema for its beta tool runner, the helper that runs tools when Claude calls them. Each `double` becomes `"type": "number"`, both fields are listed in `required`, `additionalProperties` is `false`, and the tool is marked `"strict": true` (strict tool use).

```json
{
  "name": "calculate_sum",
  "description": "Add two numbers together",
  "input_schema": {
    "type": "object",
    "properties": {
      "a": { "description": "First number", "type": "number" },
      "b": { "description": "Second number", "type": "number" }
    },
    "required": ["a", "b"],
    "additionalProperties": false
  },
  "strict": true
}
```